`devexpress-winforms-editors` is the Dx Winforms skill for the DevExpress WinForms Editors suite; Dx Winforms is DevExpress's plugin in the Claude marketplace. According to its description, the skill covers every editor under `DevExpress.XtraEditors`. That includes the `BaseEdit` hierarchy, with `TextEdit`, `ButtonEdit`, `MemoEdit`, `ComboBoxEdit`, `ImageComboBoxEdit`, `CheckedComboBoxEdit` and `LookUpEdit` among its members.